The earnings-analysis skill's workflow in Anthropic's anthropics/financial-services repository notes that companies use different terminology for their quarters and tells Claude to recognize the patterns. A first quarter may be written "Q1 2024," "Q1 FY24," "First Quarter 2024" or "1Q24," and a third quarter "Third Quarter Fiscal 2024," "Q3 FY2024" or "3Q FY24." Such labels appear in earnings release titles like "[Company] Reports Q3 2024 Results."